A supply chain modeler at an electronics firm is curious about what Claude can actually call when it works with her modeling platform's AI agents and the things they produce. She wants the exact names for her team's notes.

The Optilogic integration for Claude, shown in the Claude Marketplace, publishes its tools by name. A tool is an operation the integration makes available to Claude. Five of them concern agents:

```
list_agents
start_agent_session
prompt_agent
get_agent_response
end_agent_session
```

Three more concern artifacts:

```
list_artifacts
read_artifact
save_artifacts
```

The agent tools relate to how Optilogic describes its platform: a live digital twin of the supply chain powered by agentic AI that combines mathematical optimization, simulation and demand modeling. To use any of them, she needs a free or paid Optilogic account and must sign in at Optilogic to authorize access.